**Keeping my personal Claude account when I create a Team**

I'm setting up Claude Team for my small company, but my account is full of my own chats and projects, and I'd like to leave it as it is. Possible?

Yes. In the team-creation flow, check "Keep your personal account separate" before you complete the upgrade. A new workspace is then created for the team, while your existing chats, projects and personal data remain in your individual account rather than moving to the Team organization. Your individual subscription also stays active. Timing matters: when the box is shown and left unchecked, the upgrade happens in place, and content moved into an organization can't go back to a personal account.